**Stopping billed runs while keeping the policy files**

A team can end the billed runs that its Claude Approvals policy starts without deleting any policy file, at two costs. Automatic Code Reviews normally stop too, and the people who must approve can change. For example, this override lowers the requirement to one person only when the review passes:

```yaml
      - { if: "claude/code_review = pass", verdict: { claude: approves, seats: 1 } }
```

The method is to remove the classifiers: `claude/code_review` and every other one named in the files.